**The Claude Opus 5.5 system prompt page**

"System prompt" is the Claude Platform reference page that publishes the system prompt Claude Opus 5.5 uses on claude.ai and in the Claude apps. It sits within the Claude Platform release notes, at https://platform.claude.com/docs/en/release-notes/system-prompts/claude-opus-5-5. The final part of that address matches the model's Claude API ID, `claude-opus-5-5`. Its stated scope is claude.ai and the Claude apps, and the model it covers is Claude Opus 5.5, a legacy Opus model released on September 22, 2026.